**Standard steps are allowed, after one look at a document**

An internal OAuth authorization server, or one whose source-IP allowlist blocks Anthropic, doesn't always force a special procedure on a Claude Enterprise MCP tunnel. With both a tunnel route and split metadata, the ordinary add-connector steps work, provided the MCP server advertises the route's hostname. Without it, sign-in can fail, so edit the document to add the hostname before continuing. The place to look is `/.well-known/oauth-protected-resource` on that MCP server, in the field `authorization_servers`.